While reviewing a teammate's pull request, a developer at a library software vendor notices that the agent's catalogue server is called `catalogue` in one part of the file and `catalog` in another. He asks whether the spelling matters.

It does matter. The file defines an `anthropic_beta_agent` resource, which is how the Anthropic Terraform provider describes a Managed Agents agent. Its `mcp_servers` array lists the MCP servers that the agent connects to. Within `tools`, an `mcp_toolset` entry points at one of them through `mcp_server_name`, a string of 1-255 characters that must match a server name from `mcp_servers`. The link is required in the other direction too: every server must be referenced by an `mcp_toolset`, and unreferenced servers are rejected.

If the server is declared as `catalogue`, the toolset has to use the same spelling:

```terraform
tools = [{ mcp_toolset = { mcp_server_name = "catalogue" } }]
```